**What to gather before sending a model change**

Once testing on a copy of the agent is finished, a team using Claude Managed Agents (beta) has several decisions to ship: the new model's ID, the model settings to keep, revised prompts, and possibly a different advisor, the second model that the agent consults. All of them travel in a single agent update. The ID and the settings form one object. If the agent runs in fast mode and the new model supports that mode, the object must state `"speed": "fast"`, or speed becomes `"standard"`. That object is the value of the `model` field, spelled `Model` in C# and Go.